Claude Code managed settings that are deployed through mobile device management (MDM) tools or Group Policy sit at the top of the settings precedence order, the ranking that decides which setting applies. Users cannot override them. The README in `examples/mdm` of the anthropics/claude-code repository states this among its tips for deployments made through Jamf, Iru (Kandji), Intune, or Group Policy, and it links to https://code.claude.com/docs/en/settings#settings-files for complete documentation on managed settings and precedence.